Local Code sessions in Claude Desktop don't come back on briefly at startup once the Enterprise Admin Console has turned them off. On a device that moved to a console organization, if the most recent download of the console's configuration turned them off, they remain off at a launch while the app waits for the next download. The setting involved is `disableDesktopLocalSessions`. After the move, two values count together, the console's and the one in Claude Code's managed settings on the device, while the old profile's value doesn't.